With every premise of her cancer biology project scored, a postdoc still cannot tell whether the overall picture is dangerous. Phase 4 of the Risk Assessment and Assumption Analysis skill in Anthropic's Bio-Research plugin, Risk Profile Evaluation, has Claude analyze the completed table for four red flags. Risk levels 4 and 5 mean unlikely (10-40% confidence) and very unlikely (<10%). The Late High-Risk Problem is a level 4-5 assumption that won't read out until more than 18 months. The Multiple Miracles means more than 2-3 assumptions at level 4-5. The Dependency Chain is high-risk assumptions stacked in sequence. The Ostrich Pattern is starting with low-risk work while avoiding the high-risk tests. If her table showed a level 4 assumption with 24 months to test, it would match the Late High-Risk Problem.